**Q: I've handled computer tool calls by switching on `input.action` before. With `computer_toolset_20260801`, where does the action show up, and do I need a second implementation?**

The action moves into the block's name. Member calls of the `computer_toolset_20260801` toolset are ordinary `tool_use` blocks named after the action, for example `left_click` or `zoom`. They carry `toolset_name: "computer"` and have no `action` field in the input. One implementation can cover both shapes, as the computer-use-best-practices demo in anthropics/claude-quickstarts shows. Its `ToolCollection.run` routes on `(toolset_name, name)` and folds the name back into `action`, so the explicit `ComputerTool` serves both the explicit and the hosted declaration. Every member is implemented there, including `zoom`, which the toolset enables by default.